Solar-panel fault reports at an energy installer are summarized by a service that calls the Claude API. The service's environment already has an identity provider, but the Claude calls still depend on a years-old secret that isn't linked to any person. The platform engineer's first idea is to mint a fresh secret and rotate it by calendar.

A better option exists for this setup. The old secret is a legacy workspace key, a Developer API key that acts as no one and works in the workspace it was created in. For a workload that has an identity provider, Claude Platform's replacement is Workload Identity Federation, because it needs no long-lived key.

The condition matters. Code that the engineer runs on his own computer should move to CLI sign-in instead, and other code, such as a server with no identity provider available, should use a personal or service account key.